Typing out the same commit message format for each commit, or explaining again at each PR review how the feedback should be laid out, is repetition that Claude Code can spare you. Put the explanation into a markdown file once, and Claude uses it without prompting whenever the task comes up. That reusable file is a Claude Code skill.